Genuine clock drift on a machine or server shows up as a gap of minutes, as opposed to hours, between the timestamps that two systems recorded for the same event. It counts as a real finding, and the prescribed action is to pass it to the plant's IT. The step that reads the result this way is the offset self-check, part of onboarding in the Claude for Manufacturing plugin.